**Mid-session update of `agent.tools` and `agent.mcp_servers`**

`agent.tools` and `agent.mcp_servers` on a Claude Managed Agents session can be updated after the session has been created. The request is `POST /v1/sessions/$SESSION_ID` with this body:

```json
{"agent":{"tools":[...],"mcp_servers":[...]}}
```

Three conditions apply. The change is session-local, so it affects that session only. It is a full replacement of the arrays sent, not a merge. The session must be `idle`, the waiting status, when the update is made.